"Will this last us through retirement?" asks a man of sixty-three who is weighing whether to hire a planner. The planner, Helen, wants the written pitch to answer him with numbers.

The "Expected Outcomes" section of the investment-proposal skill, in the meeting-prep-agent plugin of anthropics/financial-services, takes 1-2 pages for this. It covers projected growth under three scenarios: conservative, moderate and optimistic. It gives the Monte Carlo probability of meeting goals, an estimate drawn from many simulated outcomes. It reports two risk metrics, max drawdown (the largest fall from a peak) and volatility. Two items are conditional. Income projections appear if the prospect is retirement- or income-focused, which this man is. A comparison to the current portfolio appears if that portfolio is known, so Helen needs his holdings to include it. The skill also requires a disclaimer that projections are hypothetical.